A cross-host redirect on a registered MCP connector URL causes Claude to drop the `Authorization` header. This applies when the URL returns `301`, `302`, `307`, or `308` pointing to a different host, and it follows standard HTTP client security behavior. The redirect target therefore receives an unauthenticated request and answers `401`. The connection then fails, and Claude shows "Authorization with the MCP server failed."